**Troubleshooting: connecting GitHub to a Claude organization plugin marketplace**

These entries apply to Claude Team and Enterprise plans, where a marketplace can sync its plugins from a GitHub repository.

**Expected path.** With Cowork and Skills both enabled, open Organization settings > Plugins & skills, click the "Marketplaces" tab, click "Add plugins," and select "Sync from GitHub." Enter the repository as owner/repo, for example `acme-corp/claude-plugins`. Two credentials are involved: your personal GitHub token is verified to confirm that you have access, and Cowork then syncs with its GitHub App installation token.

**The repository doesn't appear.** Check that the Claude GitHub App is installed in that repository.

**The repository is public.** Organization marketplaces don't allow public repositories on github.com, so use a private or internal one. A repository on your organization's GitHub Enterprise host can also be connected.

**A private plugin source on GitHub can't be fetched.** Check it against these conditions:

- On github.com, the source must have the same owner as the marketplace repository, and it is then fetched through the Claude GitHub App. If that owner is a personal account and the marketplace was added on or after December 10, 2026, a shared owner isn't enough: the source must be inside the marketplace repository.
- On your GitHub Enterprise host, your organization's GitHub Enterprise App must be installed on the source repository.

**The source meets no private-source condition.** It is fetched with no credentials, so it has to be a public repository on github.com, gitlab.com or bitbucket.org, and other hosts are rejected. To use private code anyway, copy the plugin folders into the marketplace repository and point each plugin's `source` at a relative path. A git subtree or a CI vendoring step works well.